**I run the gateway behind our Claude Desktop on 3P rollout. What must it pass through for server-side Auto mode checks, and what do I do if messages start failing?**

For `inferenceGatewayAutoModeServerChecks`, your gateway must forward both the `anthropic-beta` value and `safeguards` (session details such as rules, folder paths and a user name). It must also return `safeguard_results` and tool-use IDs. All of these have to pass through unchanged.

Losing a result matters: without the built-in check, which reviews risky actions until Anthropic ends it, a dropped result can block actions that are safe.

If messages fail, turn off both this setting and **Allow Auto mode**, then have users restart.